At a regional newspaper, the editor who looks after the newsroom's chat tools is deciding where to put a setting for the AI agent. He could set it at the top, for a workspace, or for a single channel such as the sports desk's, and he needs to know which way settings flow.

According to the claude-tag-troubleshoot plugin, a Claude Code plugin in Anthropic's anthropics/claude-tag-plugins repository, @Claude settings inherit from organization → workspace → channel. @Claude is the agent that responds when someone tags `@Claude` in a connected chat surface.

The organization is the starting level, the workspace comes next, and the channel is last. Inheritance runs in that direction, from the organization down toward the channel. For the details, the editor can consult the plugin's `config-guide` skill, a configuration reference that includes the inheritance table and best practices.